At https://docs.cloud.google.com/gemini-enterprise-agent-platform/models/partner-models/claude, Google Cloud hosts a page titled "Anthropic Claude models on Agent Platform." It answers two questions for users of Claude Models on Google Cloud (Google managed), the Claude offering that Google operates as part of Google Cloud's Agent Platform. The first is which Claude models each region offers. The second is the date on which each model retires. The same page also carries the setup steps for a Google Cloud project that can use Agent Platform, which is one of the prerequisites for making API calls.